**Q: Earnings call transcripts in the earnings-reviewer plugin: where from, and what if none is posted yet?**

The plugin's earnings-analysis skill, part of Anthropic's financial-services repository, names the company's investor relations site first, since some companies post transcripts there directly. It also lists Seeking Alpha, with the search "[Company] [latest quarter] earnings call transcript". AlphaStreet and Motley Fool are given as alternatives. When the transcript is not yet available, the skill tells Claude either to listen to the webcast replay or to note that the transcript must be waited for. Any transcript that is found must have its date checked against the earnings release date before Claude uses it.